A prompt cache hit rate of about 90% lowered costs for two groups, as Anthropic's case study reports: the code review company Greptile itself, and customers who run Greptile self-hosted on their own Anthropic instances. For the second group, the efficiency means that expanding AI code review to a larger scale does not raise costs in proportion. Greptile reached this rate of cache reuse after it moved its review agent to the Claude Agent SDK.